In its frontmatter, the zoom-meeting-sdk-macos skill of the partner-built Zoom plugin for Claude carries the setting `user-invocable: false`. The same block has a `triggers` list of seven phrases about macOS work with the Zoom Meeting SDK, covering the SDK itself, the two UI styles, and joining or starting a meeting:

```yaml
user-invocable: false
triggers:
  - "meeting sdk macos"
  - "zoom macos sdk"
  - "mac sdk meeting"
  - "mac custom ui"
  - "mac default ui"
  - "join meeting mac"
  - "start meeting mac"
```